**Fetching a skill version with a gcloud access token**

The token printed by `gcloud auth application-default print-access-token` authenticates the request below, while the project and the workspace ID are written into the URL path, not sent as headers:

```bash
curl https://claude.googleapis.com/v1/projects/$ANTHROPIC_GOOGLE_CLOUD_PROJECT/locations/global/workspaces/$ANTHROPIC_GOOGLE_CLOUD_WORKSPACE_ID/invoke/v1/skills/$SKILL_ID/versions/$VERSION \
    -H 'anthropic-version: 2026-10-21' \
    -H "Authorization: Bearer $(gcloud auth application-default print-access-token)"
```

It returns one version of the skill named by `$SKILL_ID`. This form is the Google Cloud (Anthropic managed) call to Get Skill Version, an endpoint of Claude's beta Skills API.